**Dropping cells with high mitochondrial content and nothing else**

To discard only the cells whose mitochondrial percentage exceeds 10, the QC metrics are first computed with `calculate_qc_metrics(adata, inplace=True)`. A hard threshold on `pct_counts_mt` then marks the offending cells, and the negated mask keeps the rest:

```python
high_mt = apply_hard_threshold(adata, 'pct_counts_mt', 10, operator='>')
adata_filtered = filter_cells(adata, ~high_mt)
adata_filtered.write('filtered.h5ad')
```

This is one of the custom workflow examples in single-cell-rna-qc, a skill of the Bio-Research plugin in Anthropic's anthropics/knowledge-work-plugins repository.